Priya maintains a small service that receives notifications from the Claude API about her team's sessions and agents. Her router switches on the payload's `type`, and every message lands in the same branch because the value is always `"event"`.

She is reading the envelope instead of its contents. In the Claude API's webhooks, which are in beta, every payload is a `BetaWebhookEvent` object with four fields: `type`, `id`, `created_at` and `data`. The top-level `type` is the object type and never changes. The specific event name, such as `session.created` or `agent.updated`, sits in `data.type`, inside the `BetaWebhookEventData` object. Her fix in plain Python, working on the parsed JSON body:

```python
def route(payload):
    assert payload["type"] == "event"
    name = payload["data"]["type"]
    if name == "session.created":
        return "new session"
    if name == "agent.updated":
        return "agent changed"
```